**We're on bedrock-runtime and everything goes through Converse. I assume async tools just work there like any other tool feature?**

They don't work through Converse. On Amazon Bedrock (bedrock-runtime), async tools are stable but available through InvokeModel only, so requests that use them need to go through InvokeModel. On bedrock-runtime they're also not available in AWS GovCloud.

Async tools let your application answer a slow tool call right away and send the result later. Beyond bedrock-runtime, the feature is stable on the Claude API, Amazon Bedrock, Claude Platform on AWS, Microsoft Foundry, and Claude Models on Google Cloud, in both the Anthropic managed and the Google managed offering. The supported Claude models differ from one platform to another.